**Q: Which config files does MCP Tunnels need under Compose, and what goes in them?**

Two files are needed for a Docker Compose deployment of MCP Tunnels (private beta). The MCP Gateway, which routes requests to your MCP servers, reads `config/mcp-gateway.yaml`:

```yaml
listen_addr: ":8080"
log_level: info
shutdown_timeout: 30s
tunnel_domain: abcd1234.tunnel.anthropic.com
tls:
  cert_file: /data/tls.crt
  key_file: /data/tls.key
routes:
  docs: http://docs-mcp.internal:8080
  search: http://search-mcp.internal:8080
upstream:
  allowed_ips:
    - 10.0.0.0/8
```

Substitute your own tunnel domain and servers. When `tunnel_domain` is set, each key under `routes` is a subdomain prefix rather than a full hostname, and `upstream.allowed_ips` lists the CIDR ranges the gateway may connect to. Cloudflare's tunnel agent, cloudflared, reads `config/cloudflared-config.yaml`, which points it at the gateway:

```yaml
ingress:
  - service: http://mcp-gateway:8080
```